A team with a working OpenAI integration can try Claude models without rewriting it. Swapping in a different API key, base URL and model name is enough to run a test. Anthropic's OpenAI-compatible API endpoint makes this possible; it has been offered since February 27, 2025, and its scope is core chat completions functionality.